Which contacts, offices and records can Claude see when it is connected to BoldTrail? Only those tied to the signed-in person's BoldTrail account and role are recognized. Whatever Claude does through the connection is carried out as that same person; in the listing's words, "Every action is performed as you." These rules describe the BoldTrail plugin in the Claude marketplace.